**The cost table for my Claude Code plugin skips the hook and the MCP server. Are both free?**

`claude plugin details` gives neither of them a cost estimate or a per-component row, but for different reasons. The inventory states them:

```text
  Hooks (1)  PostToolUse  (harness-only — no model context cost)
  MCP servers (1)  formatter-tools  (tool schemas resolved at runtime; not counted)
```

A hook is harness-only, so it has no model context cost. An MCP server is a different case: its tool schemas are resolved at runtime, so the command leaves them out of the count, and a missing row doesn't tell you what they add. To measure a plugin's MCP tools, start a Claude Code session with the plugin enabled, run `/context`, and read the `MCP tools` category.